**Before I schedule the cutover from Opus 5.5 to Fable 5.2, is there any account-level setting that could block all traffic on day one?**

Data retention can. Claude Fable 5.2 requires 30-day data retention and isn't available under a legacy zero data retention (Legacy ZDR) arrangement unless Anthropic expressly authorizes it. If your organization or workspace runs Claude Opus 5.5 under Legacy ZDR and you switch without changing anything, every Claude API request to `claude-fable-5-2` returns a 400 `invalid_request_error`.

Find out whether you're on Legacy ZDR first. If you are, either enable 30-day retention for a workspace or contact your Anthropic account team, and do it before you change the model ID.